A token meant for some other server should not be accepted by an MCP server, and access tokens should be validated before a request is processed, using secure OAuth 2.1 with certificates from recognized authorities. Where API keys are used, they go in environment variables, never in code, and get validated at server startup. A failed authentication should produce a clear error message. Anthropic lists these practices under authentication and authorization in the MCP server best practices reference of its mcp-builder skill, in the anthropics/skills GitHub repository.